# Troubleshooting: questions about machine-to-machine authorization in MCP

These entries concern SEP-1046, a Model Context Protocol (MCP) proposal created on 2025-07-23. It has Final status and describes the design as accepted, so check the current MCP specification and its changelog before changing an implementation.

**Problem: an automated client has no person to approve an interactive authorization.**
This is the situation SEP-1046 was written for. It recommended that the MCP authorization specification allow the OAuth client credentials flow, which enables machine-to-machine scenarios where an end user is unavailable.

**Problem: older revisions of the authorization specification seem to disagree about client credentials.**
They did differ. The original text mentioned the flow and later revisions dropped it. At the time of SEP-1046, the result was a specification that was silent on machine-to-machine authorization.

**Problem: SEP-1046 does not say what belongs in the JWT.**
Nothing has been overlooked. The proposal encouraged JWT (JSON Web Token) Assertions as per RFC 7523 but did not define how to fill in the token. It also did not define how to discover the client's JWKS (JSON Web Key Set) URI, which is used to validate the JWT. Both matters waited on the maturity of other RFCs that can define such profiles.

**Problem: a team fears that the change breaks its existing authorization flows.**
SEP-1046 described itself as fully backward compatible. It introduced client credentials as an additional flow and made no alteration to the flows MCP already had.